Adspirer Retail Media Ads, a plugin on the Claude marketplace, plans, launches and optimizes campaigns on Amazon Ads and Walmart Connect. It has full read and write access to campaigns, so it can change them as well as look at them. That access comes with a condition: according to the plugin's listing, every spend-affecting change requires the user's approval.